`client.messages.batches.results()` in the Anthropic TypeScript SDK reads the results of a batch from Claude's Message Batches API. The call takes the batch ID and is awaited, and its value is iterated with `for await`. Every item has the `custom_id` assigned to the original request and an outcome in `result.result.type`. Below, `messageBatch` is the created batch.

```typescript
for await (const result of await client.messages.batches.results(
  messageBatch.id,
)) {
  console.log(`[${result.custom_id}] ${result.result.type}`);
}
```